When a background thread rewrites a conversation summary while the chat keeps running, the summary is shared state and has to be updated safely. The Claude Cookbook's instant compaction example, written in Python with the Anthropic SDK, faces exactly this with its session memory, the compacted form of the conversation. Its answer is a standard Python lock, a `threading.Lock`, which `InstantCompactingChatSession` stores as `_lock` when the session is constructed:

```python
self._lock = threading.Lock()
```